**Q: Is there a way to look up Nazi Party members from inside Claude?**

Yes. The Claude marketplace on claude.com lists a plugin called "NSDAP Archiv - DER SPIEGEL", and its short description reads "Search for NSDAP party members". NSDAP is the abbreviation for the Nazi Party, so the plugin's subject is the people who belonged to that party. The name carries the publisher DER SPIEGEL, which the listing credits with making the membership records searchable. To use the plugin, a person adds it to Claude through the "Add to Claude" link on its marketplace page, which opens in a new tab.